**Precisely what guarantees do I get from verifying the Access Transparency log?**

Verifying the transparency log (beta, Claude Compliance API) establishes three things.

First, the leaf fields of an event you hold, meaning the fields serialized into its log entry, match what Anthropic committed byte for byte.

Second, the log only grows. If you check against a checkpoint you kept (a signed commitment to the log at that time), verification fails when a committed event has since been deleted or rewritten. It fails as well when you're shown a history that differs from the one served to you earlier.

Third, additions can go only at the end, so nobody can slip an event into history you have already verified.